**One citation-enabled search result is enough to trigger a 400 in the Claude API**

A request to the Claude API can be rejected with status 400 even though it holds no `document` block at all. This happens when a `search_result` block has citations turned on and the request also asks for structured outputs. Any user-provided document with citations enabled counts, whichever of the two block types carries it. To find the other half of the conflict, look for the structured outputs parameter, which is named `output_config.format`, or `output_format` in its deprecated version.